Getting back up to speed on a codebase left untouched for months took minutes instead of a day for one technology executive profiled by Anthropic on July 8, 2026. That executive was Thomson Reuters CTO Joel Hron, and the tool he credited was Claude Code. Hron, who came to Thomson Reuters when the company acquired his startup, said using it in his own work had allowed him to "be far more technical again."